**I've got `reviewer.md` working through `ant apply`. Now I want a coordinator agent that hands code review off to it. What goes in the coordinator's file?**

Add a `multiagent` block to its frontmatter and name the reviewer by relative path. With both files in `agents/`, `agents/lead.md` looks like this:

```markdown
---
name: Engineering lead
model: claude-opus-5-6
multiagent:
  type: multiagent_20261001
  subagents:
    type: enabled
    predefined_agents:
      - ./reviewer.md
---

You coordinate engineering work. Delegate code review to the reviewer.
```

Note the two `type` values: `multiagent_20261001` on the block itself and `enabled` on `subagents`. `ant apply` replaces `./reviewer.md` with the reviewer's real Claude API ID. A path in `predefined_agents` requires CLI version 1.40.0 or later, which is newer than the 1.30.0 that `ant apply` needs in general.